**Is the type just `"advisor"`?**

*Writing a tools entry from memory for the Claude API feature where a stronger model advises a cheaper one. I typed `"type": "advisor"`. Correct?*

No, that value belongs in a different field. The advisor tool, a server-side tool in beta, has the type string `advisor_20260301`, with the digits included. The plain word `advisor` is the tool's `name`. A definition carries both, along with the model that gives the advice:

```json
{
  "type": "advisor_20260301",
  "name": "advisor",
  "model": "claude-opus-5-5"
}
```

The `model` shown here is the advisor only. The executor, meaning the model that generates most of the output and asks for guidance, is set by the top-level `model` of the request, and the advisor has to be at least as capable as it.